**"(no .env.setup — run ./setup.sh first)" in Agent Battle**

This message appears in two cases during Agent Battle troubleshooting: `RELAY_URL` has no value after `.env.setup` is sourced, or the request to `${RELAY_URL%/}/p/${RELAY_KEY}/status` fails. It therefore does not prove that the file is missing. That status request is how the Minecraft bot's relay registration is checked, and the next step queries the event server at `${LEADERBOARD_URL:-http://localhost:8888/api}/leaderboard`. Both requests belong to the health check of the `cwc-fix` command in Anthropic's anthropics/cwc-workshops repository.